**New to this. Before trying the launch-your-agent skill, what do I need? Do I paste my API key into the chat when it asks?**

Don't paste the key into the chat. Anthropic's launch-your-agent skill keeps it in a local `.env` file, and the README says it never goes into the chat. There are two requirements. First, Claude Code has to be installed and signed in. Second, you need an Anthropic API key for your own account. You don't have to prepare that key ahead of time, because you create it during the flow at platform.claude.com → API keys. As for cost, the README's statement is "Runs cost cents."